Ten minutes before a meeting, a product manager named Devi has a dense PDF open, a statistic she half trusts, and a long Slack thread she was just added to. She needs quick answers and has no document to produce.

Anthropic's deployment guide points her to Chat, one of three ways to work with Claude in the desktop app alongside Claude Cowork and Claude Code. The guide recommends Chat for quick exchanges such as a question, a rewrite or a quick brainstorm, because it is fast, conversational and needs no setup.

Devi's three problems match the guide's own examples: reading a dense PDF and asking for the one-sentence takeaway, sanity-checking a claim ahead of a meeting, and making sense of a long Slack thread walked into cold. Each ends in an answer. The guide reserves Claude Cowork for tasks that end in a deliverable.